Dana, a customer support lead, mentions `@Claude` in her team's Slack channel to summarize a long complaint thread. Instead of a summary she receives a notice, and a colleague in another channel hears nothing back at all. Their workspace is paired with the company's Claude organization.

Both symptoms match channels still on Legacy, the retired earlier Claude in Slack. A workspace or channel left on that version gets a notice or no reply in channels, never an answer. The current version is Claude Tag, and an admin makes the change: under **Claude's access > Channels**, rows marked **legacy Claude in Slack** in the **Changes from defaults** column are the affected ones. On each one's **Advanced** tab, the admin sets **Claude Tag version** to **New**. In a workspace that no organization has paired, people instead get a reply that it isn't set up for Claude Tag.